**Worked example: three animation requests and the Krea plugin**

A designer has added the Krea plugin to Claude. The plugin includes a Krea connector that connects to api.krea.ai and four skills: faceless-video, krea-generate, krea-marketing, and krea-motion. The designer has three pieces to make, and the skill descriptions sort them.

*Request 1: animate a company logo.* The krea-motion skill is described as being for product, brand, and marketing motion, and animating a product still, render, logo, or mark is on its list. A logo animation fits there.

*Request 2: turn a product render into a loop for a product detail page.* Web and PDP (product detail page) loops are also named under krea-motion, alongside reveal films, so this request matches the same skill.

*Request 3: animate an anime character.* Here krea-motion is the wrong choice. Its description states that it is not for anime, character, or narrative animation, and it directs that work to krea-generate.

The krea-generate skill has a broad role in the plugin. It provides model recommendations and prompting guides, and its description says to use it before any image, video, edit, or enhancement generation. The stated exception is the simplest one-shot request. For the anime character, the designer would turn to krea-generate for a recommended model and guidance on the prompt before generating anything.